When above-level students design a solution with the science concept, the extension is an engineering application. When they meet a situation in which the phenomenon behaves differently and must generalize, it is a counter-phenomenon or anomalous case. When students in grades 3+ link their qualitative explanation to a mathematical relationship, it is quantification. These definitions are from rule R7 of `references/science.md` in the `k12-lesson-differentiation` skill, in Anthropic's anthropics/k12-teacher-skills repository.